**Q: Before I set up an environment for "Ship Your First Managed Agent": which package versions was it tested on, and what's the license?**

Anthropic's workshop was tested with `anthropic==0.116.0` and `streamlit==1.46.1`. Its `requirements.txt` pins both, so the normal install step picks them up:

```bash
pip install -r requirements.txt
```

Setup also needs Python 3.10+, Claude Code and an Anthropic API key. The workshop, which lives in the anthropics/cwc-workshops repository on GitHub, is licensed under Apache 2.0. Its README labels it a workshop sample that is not maintained and not accepting contributions.